**Approving a call and swapping in `npm run lint` from a Claude Code hook**

To let a pending tool call proceed in Claude Code while changing its command to `npm run lint`, a hook on the `PermissionRequest` event returns this JSON:

```json
{"hookSpecificOutput": {"hookEventName": "PermissionRequest", "decision": {"behavior": "allow", "updatedInput": {"command": "npm run lint"}}}}
```

The approval is `behavior: "allow"`, and the replacement input is `updatedInput`. Both live in `decision`, which doesn't go at the top level of the output. It is nested, together with the event name, inside `hookSpecificOutput`.